Claude has just returned a draft of reusable deal-analysis guidance for a signage manufacturer's sales tool, and the developer is ready to try it out. The draft defines basic sales terms and places the database layout in the middle of the instructions.

That draft is an Agent Skill on Claude Platform, and it should get two edits from "Claude A," the authoring instance, before any test. The first edit is for conciseness and removes what Claude does not need: "Remove the explanation about what win rate means - Claude already knows that." The second improves how the content is arranged: "Organize this so the table schema is in a separate reference file. We might add more tables later."

With both passes finished, the developer loads the Skill into a fresh instance, "Claude B," and tests it on related use cases.